**After our client-side compaction runs, the count of lost thinking blocks jumps, though the same reasoning seems to be involved. We track drops by position. Related?**

Very likely. On Claude API models with preserved thinking, `drop_block` reports each invalidated block as an `input_transformations` entry with a `path`. That `path` describes where the block sits in one request. Truncating or compacting the history shifts the indices, so a block you already counted turns up at a new position and gets counted a second time. Use the `path` only to find the block in the body you sent, then identify it by `signature` (or by `data` for `redacted_thinking`). `drop_block_probe.py` works this way: it keys on the block and keeps the path just as part of the record.